**Probably ours is not good enough**

A theatre company's script lost the response to an upload of its cue-sheet plugin. A new entry appeared at about the right time from the shared key, with no build note on it. The developer's draft code accepts it as a likely match.

The stored-upload check for the Plugins API on Claude Platform resolves doubt in the other direction. When a key is shared or its `api_key_id` is unknown, you compare the version's `release_notes` with what you uploaded. If `release_notes` is `null`, or you cannot tell for another reason, treat the plugin or version as not yours.

After Create a version, that leads to sending the upload again, which can leave two identical versions. After a resent Create a plugin returns `409 plugin_name_taken`, it leads to the general guidance for that error.